**Q: My teammate's Claude Code sessions seem to start with different approval behavior from mine. Isn't there one fixed default for everybody?**

There isn't a single starting mode for everyone. The mode a new session begins in depends on your Claude Code version and your settings, so two people can see different behavior. Permission modes control what Claude may do without asking you. Manual asks before file edits and shell commands. Accept edits allows file edits and common filesystem commands without asking, while other commands need approval. Plan mode explores without editing source files and compiles a plan first. Auto mode drops routine prompts while a background classifier checks most actions. Comparing your versions and settings is the way to explain the difference.